# Decision Guide: Reviewing, Instructing and Reusing Work in Claude Cowork

Zapier staff described these practices in Anthropic's customer Q&A on Claude Cowork. Each reflects the view of the person named.

**How closely should the output be reviewed?** It depends on the task, according to AI Automation Engineer Larisa Cavallaro. She said people relax the review loop for familiar work but keep it for anything novel or high-stakes.

**What belongs in the request?** State what you need to do with the result as well as what to produce. Cavallaro said this returns something far more useful than expected. She ranked being vague about the output as the second mistake people make, with underestimating scope as the first.

**What should a reviewer look for?** Head of Product Marketing Joe Stych handles homepage concepting by giving directional edits and letting Cowork regenerate, a loop he called "lightweight but deliberate." He said judgment is what is hard now, which means hearing when a line sounds wrong, catching a bad metric before it ships and spotting messaging that drifts from what the product actually does.

**What if the task will recur?** Stych uses custom skills, reusable instructions that encode how his team writes and thinks about positioning, so he does not re-prompt from scratch. The biggest mistake, he said, is treating Cowork as a conversation that ends. He closes every session with "what should we remember from this?" and Claude captures the answer.

**Where should skills live?** Zapier uses several AI platforms internally and prioritizes interoperability, Stych said. It stores Skills in local files instead of on Cowork specifically, which allows easy retrieval, modification and headless use across the organization and across platforms. Zapier pairs them with client-agnostic Zapier MCP servers that define custom tools it uses often.